**I'm new to the email-agent demo in anthropics/claude-agent-sdk-demos. Where do I put my action files, and do I have to make the log folder myself?**

Put action templates (the TypeScript files that define one-click actions) in `agent/custom_scripts/actions`. Under the demo's Actions Specification (v2), `ActionsManager` reads them from there and writes execution logs to `agent/custom_scripts/.logs/actions`.

You don't need to create the log folder. The constructor calls `ensureLogsDir()`, which runs `mkdir(this.logsDir, { recursive: true })` when the directory doesn't exist yet.

Both paths are built from the process's working directory, so they depend on where you start the process:

```typescript
private actionsDir = join(process.cwd(), "agent/custom_scripts/actions");
private logsDir = join(process.cwd(), "agent/custom_scripts/.logs/actions");
```